Whether a developer is starting from nothing or from an existing codebase, Claude can help with Claude Opus 5.6. A fresh start and a prompt update look like this:

```text
/claude-api build a small app that uses claude-opus-5-6
```

```text
/claude-api update this project’s prompts for claude-opus-5-6. Only fix behavior that I confirm.
```

A check with no edits, followed by the migration itself, looks like this:

```text
/claude-api list what breaks moving to claude-opus-5-6. Don’t edit code.
```

```text
/claude-api migrate this project to claude-opus-5-6
```

All four requests begin with the `/claude-api` command.